**A teammate keeps updating our shared agent, and I'd like production sessions to move to a new version only when I decide. We pass the agent's ID today. What should change?**

Switch from the ID string to the pinned-version object. In Claude Managed Agents (beta), agents are versioned, and a session created with a bare ID string uses the latest version, so each new session picks up your teammate's most recent update. An object with `type` set to `"agent"`, plus `id` and `version`, gives you exact control over which version runs and lets you stage rollouts of new versions independently. In the Python SDK:

```python
pinned_session = client.beta.sessions.create(
    agent={"type": "agent", "id": agent.id, "version": 1},
    environment_id=environment.id,
)
```

Change the `version` number when you want new production sessions to move forward. On Amazon Bedrock, most session samples like this one need changes.